The Sequenzy plugin for Claude, made by Sequenzy for running its email marketing from Claude, covers seven areas according to its Claude marketplace listing. These are subscribers, segments, campaigns, sequences, templates, transactional email and delivery stats. The range therefore includes transactional email alongside marketing items such as campaigns and sequences, and it extends to statistics on delivery.